No choice of supervision style lets a clinic's court filing skip supervision, because filing with a court or agency counts as a consequential action. Two mechanisms back this rule. One is the workflow recorded under the `## Supervision style` heading of `~/.claude/plugins/config/claude-for-legal/legal-clinic/CLAUDE.md`. The other is the Part 0 role check, which confirms that the clinic setup is owned by a licensed supervising attorney. The rule appears in the supervision routing step of `/legal-clinic:draft`, in Anthropic's claude-for-legal repository.